**Q: Which parts of investing does T. Rowe Price use Claude for?**

Three areas of the investment process, as of the September 10, 2026 announcement by T. Rowe Price and Anthropic: research, multi-step processes, and tool building.

- **Research:** investment professionals ask Claude Cowork to synthesize complex information.
- **Multi-step processes:** teams work with Claude Cowork on knowledge-intensive tasks where consistency and oversight matter.
- **Tool building:** developers work with Claude Code to build and improve tools that support investment and operating teams.

Claude Cowork serves the first two areas, and Claude Code serves the third.